**Q: My instinct is that a comps sheet is better with every valuation metric I can compute. Does the comps-analysis skill in Anthropic's market-researcher plugin add all of its optional ones?**

No. The skill, in Anthropic's financial-services repository, states a key principle of including 3-5 core multiples that matter for the industry: "Don't include every possible metric just because you can." Its optional valuation metrics are chosen by context. FCF Yield (free cash flow over Market Cap) suits cash-focused analysis, and the PEG Ratio (P/E over growth rate) suits growth companies. Price/Book fits asset-heavy businesses, ROE/ROA (return on equity and on assets) serves profitability comparison, and Revenue/EBITDA CAGR (compound annual growth rate) serves trend analysis. Asset Turnover (Revenue/Assets) covers operational efficiency, and Debt/Equity covers capital structure analysis.